# Worked example: which proposed administrators did an organization approve?

An analyst has pulled Centralized Management activities from the Claude Compliance API (`GET /v1/compliance/activities`) and wants to see each approval next to the version of the proposed administrators it concerned. The date-time field `set_changed_at`, optional on both relevant types, carries the version.

On `parent_organization_centralized_management_setup_updated`, the field tells when the proposed administrators last changed as of that event. Events with an equal value belong to one version. On `parent_organization_centralized_management_organization_updated`, it identifies the version that an approval, withdrawal or inclusion applied to.

This plain Python groups already-parsed activities by parent and version:

```python
from collections import defaultdict

PREFIX = "parent_organization_centralized_management_"
versions = defaultdict(lambda: {"nominees": [], "approvals": []})

for a in activities:
    stamp = a.get("set_changed_at")
    if stamp is None:
        continue
    key = (a["parent_organization_id"], stamp)
    if a.get("type") == PREFIX + "setup_updated":
        if a["action"].startswith("nominee_"):
            versions[key]["nominees"].append(
                (a["action"], a.get("nominee_account_id"), a.get("nominee_role"))
            )
    elif a.get("type") == PREFIX + "organization_updated":
        versions[key]["approvals"].append(a["action"])
```

The nominee tuples come from three setup actions. For `nominee_added`, `nominee_removed` and `nominee_role_changed`, `nominee_account_id` (for example "user_01HX...") names the administrator concerned. The proposed role, `nominee_role`, is `admin`, `owner` or `unspecified` and goes with `nominee_added` and `nominee_role_changed` only, so a removal is not expected to carry one.

The approvals list collects the `action` of the organization-level type, whose full set is `approved`, `approval_withdrawn`, `force_included`, `joined`, `reminder_sent` and `unspecified`. Reminders never reach a group in this code, because `set_changed_at` is absent on them and the `continue` skips them. An analyst who wants reminder counts has to tally `reminder_sent` separately.